**For the incident timeline, what time should I record as "access ended" for a connect token we revoked on our Claude Enterprise MCP tunnel?**

Record two times, because the revoke has two effects. A connect token is what a cluster or host uses to connect to the tunnel, and from the revoke on, it can't open new connections. Connections that were already open last a little longer: they end within about 5 minutes in the normal case.

The exception is an outage of Anthropic's token check, during which they end within 1 hour. So for a revoke at 14:00, existing connections are gone by roughly 14:05, or by 15:00 under that outage. Until they end, the token's holder can still take your requests, though the token alone doesn't let them read any.